Clients that watch one session and its threads share an allowance of open event streams on each self-hosted Claude Managed Agents server. With the default allowance of `64`, opening a 65th stream on that server returns a `429` error. The allowance is `limits.max_streams_per_session` (`CMA_LIMITS__MAX_STREAMS_PER_SESSION`), and `0` lifts it. Quiet streams don't stay open forever, since the server closes one after `10m` without an event by default. That period is `limits.event_stream_idle_timeout` (`CMA_LIMITS__EVENT_STREAM_IDLE_TIMEOUT`), which needs a value above zero.